Volunteers at a weekend hackathon are building a food-bank pickup scheduler on the Claude API, and several keep clicking the wrong entry when the browser asks where to sign in. Their agents end up where teammates can't see them, since the API shows only the resources of the workspace a token belongs to.

The `ant` CLI, Anthropic's command-line tool, offers two ways to log in a named profile:

```sh
ant auth login --profile pickups
ant auth login --profile pickups --workspace-id wrkspc_01...
```

The first form opens an organization and workspace picker in the browser and leaves the choice to the person signing in. The second binds the profile directly to the given workspace and skips the picker. The organizer shares the second line with the real workspace ID filled in. Either form creates the `pickups` profile if it doesn't exist.